Defining typed models for her team's Claude API client, Lucía needs to know what extra structure accompanies the errors about an organization's outside keys. Each Claude API External Keys error has a `details` object that contains its `error_code`, and each error has its own details type:

| Details type | `error_code` |
|---|---|
| `ExternalKeyChangedErrorDetails` | `"external_key_changed"` |
| `ExternalKeyInWorkspacePolicyErrorDetails` | `"external_key_in_workspace_policy"` |
| `ExternalKeyValidationFailedErrorDetails` | `"external_key_validation_failed"` |
| `ExternalKeyValidationTimedOutErrorDetails` | `"external_key_validation_timed_out"` |

The `details` object of a changed-key error, for example, holds this field:

```json
{"error_code": "external_key_changed"}
```

Because every type is paired with one fixed `error_code` value, Lucía can write four models and choose among them by reading that field.